PR Steward, the Claude Code feature that watches GitHub pull requests, stops on a pull request that goes quiet. Its comment begins `Claude PR Steward stopped watching this pull request because for <N> days no person has commented or reviewed here`. For that number of days, no person commented or reviewed, and nobody but PR Steward pushed. Add the `claude-pr-steward-watching` label or comment `@claude steward` to start it again.